**Q: Classmethod already had Claude Code upgrading its Cloud Run Functions automatically, correct?**

Not at the time of Anthropic's customer story, which listed that as a plan. The Japanese cloud integrator planned infrastructure integration for automatic Cloud Run Functions upgrades as part of its technical expansion, together with improved UI implementation that adheres to design systems. Classmethod also intended to extend Claude Code to development-adjacent tasks, with library updates and detailed design generation given as examples. In addition, it meant to explore Claude Code's sub-agents functionality for even greater automation. All of these were described as future directions for Classmethod's use of the tool, not as results already achieved.